An engineering manager wonders how his weekday summary avoids repeating yesterday's news if the agent starts from scratch each morning. In the Daily brief quickstart on Claude Managed Agents (anthropics/claude-quickstarts), every scheduled run is indeed a fresh session. The cron schedule in `deployment.md` starts it, it follows the run steps in `agent.md`, and it has a budget of $5 per run.

Continuity comes from two memory stores. The session reads `/mnt/memory/preferences/preferences.md` from a read-only store, so it sees his preferences on each run and cannot edit them. It both reads and writes `/mnt/memory/state/`, which holds bookmarks, the ledger, notes and run records. Each source has a bookmark, so a late or skipped run loses nothing, and the ledger is what stops the agent repeating yesterday's items.